**Log line I can't decode: "retry without it." Without what?**

From a Claude Managed Agents `limited` cloud sandbox, status 400:

```
cannot be redeemed from a sandbox with restricted network access; retry without it
```

**Answer:** "It" is a fallback credit. Your code sent a Messages API request that tried to redeem one, and the Claude API refused because the request came from a `limited` sandbox, which has restricted network access (Managed Agents is in beta). Resend the request with no credit, or make the call from outside the sandbox.

One exception affects what you'll see in logs. In best-effort mode the API doesn't send this 400 at all, and a retry with no appended assistant message runs at the normal price.